**Caching the skill catalog without trusting it blindly**

Viktor's coding agent fetches a Model Context Protocol (MCP) server's catalog of workflow guides on every turn. He has hard-coded a cache timer, and he is tempted to skip file checks while the cached copy is recent.

SEP-2640, the MCP Skills Extension proposal (created 2026-04-23), offers a better basis for caching. In MCP protocol versions 2026-07-28 and later, the `skills/list` result also carries `ttlMs` and `cacheScope`, the list-caching attributes that SEP-2549 defines for `tools/list` and `resources/list`. Their semantics are the same here: `ttlMs` is a freshness hint for the listing, and `cacheScope` is a cache-scope marker.

Neither is an integrity property. The extension's integrity and verification rules govern skill content regardless of how fresh a cached listing is. Viktor can replace his timer with these attributes on those protocol versions, but the file checks stay. SEP-2640 is Final and does not track later protocol changes.